Two days before a call with a prospect, Devon learns that the buyer is also talking to a rival vendor. He sells for a living, and he wants to prepare for the comparison: how to position his product, which objections to expect, and what won and lost deals and buyers' comments can tell him.

The Klue plugin in the Claude marketplace is described for this kind of work. Its listing presents it as competitive research for Klue, offering "grounded seller guidance" on six subjects: competitors, positioning, objections, win/loss, buyer feedback, and deals. Devon's questions fall under those headings, since the rival is a competitor, the pushback he expects counts as objections, and past outcomes belong to win/loss. The plugin also includes a connection to Klue's MCP (Model Context Protocol). He can find it at https://claude.com/marketplace/plugins/klue.